In a desktop note-taking app written in Java, the window freezes whenever Claude writes a summary. The thread that makes the request sits in a loop reading pieces of the reply, so it can do nothing else until the last piece has arrived.

Asynchronous streaming in the Anthropic Java SDK removes that wait, because it streams without blocking the current thread. Calling `async()` on the default synchronous client switches it to asynchronous execution. From there, `createStreaming` returns an `AsyncStreamResponse` (`com.anthropic.core.http.AsyncStreamResponse`) where a synchronous client would return a `StreamResponse`. The app consumes it by passing `subscribe()` a callback that receives each chunk, a `RawMessageStreamEvent`:

```java
client.async().messages().createStreaming(params).subscribe(chunk -> {
    IO.println(chunk);
});
```

In this snippet, `params` is the `MessageCreateParams` that holds the note to summarize. `IO.println()` comes from JDK 25 style code, and `System.out.println()` replaces it on older versions.